**The Zoom Video SDK for Windows as a tree of singletons**

Among the partner-built plugins in the GitHub repository anthropics/knowledge-work-plugins is the Zoom plugin, which includes a Windows Video SDK concept guide titled "SDK Architecture Pattern". The guide holds that every feature of the Zoom Video SDK works through one universal 3-step pattern. An app first gets a singleton (the SDK, a helper, the session or a user), then implements the delegate `IZoomVideoSDKDelegate` to handle event callbacks, and finally subscribes and uses the feature by calling methods and receiving events. A developer who understands this pattern, the guide says, can implement any feature.

The first step depends on the shape of the SDK. It is a tree of singleton objects, and the guide's key insight is "You don't construct these objects. You navigate to them." The root comes from `CreateZoomVideoSDKObj()`, and four levels sit beneath it.

```cpp
IZoomVideoSDK* sdk = CreateZoomVideoSDKObj();

// Level 1: Helpers (control YOUR streams)
IZoomVideoSDKVideoHelper* videoHelper = sdk->getVideoHelper();
IZoomVideoSDKAudioHelper* audioHelper = sdk->getAudioHelper();
IZoomVideoSDKShareHelper* shareHelper = sdk->getShareHelper();
IZoomVideoSDKChatHelper* chatHelper = sdk->getChatHelper();

// Level 2: Session
IZoomVideoSDKSession* session = sdk->getSessionInfo();

// Level 3: Users
IZoomVideoSDKUser* myself = session->getMyself();
IVideoSDKVector<IZoomVideoSDKUser*>* remoteUsers = session->getRemoteUsers();

// Level 4: Canvas/Pipe (per user)
IZoomVideoSDKCanvas* canvas = user->GetVideoCanvas();
IZoomVideoSDKRawDataPipe* pipe = user->GetVideoPipe();
```

Level 1 holds four helpers, for video, audio, share and chat, which control the app's own streams. Level 2 is the session. Level 3 holds the users, reached through the session: `getMyself()` gives the local user and `getRemoteUsers()` gives a vector of the others. Level 4 belongs to each user individually and consists of a video canvas and a raw data pipe.